**Check the Secret name before choosing a rollback target**

Before picking a revision to return to, look at which connect token Secret it names. After a Claude Enterprise MCP tunnel has had its token replaced, older revisions can point to a Secret holding the token that the Owner revoked, and a tunnel stack install doesn't stay connected on a revoked token. The rule is therefore fixed once revocation has happened: a revision that names an old Secret is not a valid rollback target.